To price a 5-minute cache write on an accelerated Claude Opus 5 request, begin with the $10 per million input rate and multiply by 1.25, which gives $12.50. If the request is also restricted to US-only inference on the Claude API, multiply again by 1.1 for $13.75. The $10 figure is the input price for fast mode (up to 2.5x higher output tokens per second, in research preview on Opus 5). Prompt caching multipliers and the data residency multiplier both build on that fast mode price.